`couchbase-data-modeling` is one of the four skills in the Couchbase plugin for Claude. It designs document models, chooses document boundaries and picks access patterns for Couchbase. Its description says the work is "grounded in real cluster data via the MCP server," meaning the Couchbase MCP server that the plugin includes. A user's question about a document model is one of the cases it is meant for.